**Why Claude Code's context usage can be an estimate behind a gateway**

Context usage that Claude Code derives from character counts is an estimate, and Claude Code falls back to that method when the LLM gateway it connects through offers no way to count tokens. A gateway is allowed to leave this out. The optional piece is the token-counting endpoint, such as `/v1/messages/count_tokens` for the Anthropic Messages format. One exception applies to Anthropic's self-hosted Claude apps gateway, where certain sessions can answer a `501` from token counting with a billed model request.